**Request for approval: follow-up trials after our first effort sweep**

*Background.* We replayed our deployment agent's sample requests on the Claude API at `low`, `medium` and `high` effort, on a single model that exposes the effort parameter, and compared pass rate and mean cost per level. The sample deliberately contains rollback scenarios that we know are difficult. Easy tasks produce the flattest curves, and higher effort pays for itself on the hard tail, so leaving those scenarios out would have hidden the effect we wanted to measure.

*Safety.* The agent's tools restart services. All replays ran in a scratch environment or against stubs. Had neither been possible for a request, we would have limited the sweep to the safe requests and reported that, since no sweep is worth mutating production.

*What one run showed.* `low` fell clearly behind. `medium` and `high` differed by one task. A difference of a task or two, or of cents in mean cost, is noise on a single run, so we cannot yet rank those two levels.

*Ask.* Fund repeat trials at `medium` and `high` only. The attached estimate gives their cost so it can be weighed against the possible saving. `low` is out of contention and needs no reruns.

*How we will act on the result.*
- Flat: `medium` does this workload's job, and we adopt it.
- Steep: `high` earns its extra cost, and we have a measured figure to show it.
- Mixed: we name the tasks that flipped. They become candidates for re-running failures at higher effort or for varying effort per user turn.